**Q: Where does the merchant agent in anthropics/commerce-agents keep its grounding rules, and where's the data fence?**

They are in separate modules of the `merchant_agent` package. `grounding.py` holds the metrics and queue grounding rules and the `change_requested` detector, which the package's README describes as "for the earlier models". The grounding lexicons are settings in `MerchantAgentConfig`, defined in `config.py`.

The fence is named `merchant_data`. The modules `fencing.py` and `memory.py` hold that fence and the extraction prompt. Fencing also appears in `prompt.py`, where `build_dynamic_context` is fenced and built per request, in contrast to the cached `build_static_system`. All of these files are under `merchant-agent/core`.